Refunds over $200 at a concert-ticket company need a supervisor's approval. The developer of its support agent, built on the Claude API, assumed the agent would somehow respect that rule, then watched it request a large refund through a generic "run action" tool that took free text.

Claude doesn't know an application's security boundary, approval policy or UX surface. It emits tool calls, and the harness, which is the developer's code that receives and handles those calls, decides what happens next. The shape of the tool calls therefore determines what the harness can do. A free-text action gives it nothing dependable to check. A dedicated refund tool with a typed amount argument lets the harness compare the amount with $200, hold the call and ask a supervisor. The developer redesigns the tool so that the harness can enforce the policy.